**Where Claude Code reads `modelPicker`**

`modelPicker`, the Claude Code setting (v2.1.242 or later) that customizes the `/model` picker, is read from three sources only: managed settings, the `--settings` flag and user settings (`~/.claude/settings.json`). Project settings (`.claude/settings.json`) and local settings (`.claude/settings.local.json`) are ignored for this key, so a repository you clone can't relabel the picker. The highest of the three sources that sets the key supplies the entire lineup, and lineups from two sources are never combined.